**The MCP `tools/call` request**

A `tools/call` request in the Model Context Protocol (MCP) is a JSON-RPC 2.0 message that executes a tool. Its `params` hold the tool's `name`, its `arguments` and `_meta`. The arguments conform to the tool's `inputSchema`, the JSON Schema for its inputs. All other tools are called the same way, each with its own `name` and `arguments`. A complete request for version 2026-07-28:

```json
{
  "jsonrpc": "2.0",
  "id": 1,
  "method": "tools/call",
  "params": {
    "name": "searchFlights",
    "arguments": {
      "origin": "New York",
      "destination": "Barcelona",
      "date": "2027-06-15"
    },
    "_meta": {
      "io.modelcontextprotocol/protocolVersion": "2026-07-28",
      "io.modelcontextprotocol/clientInfo": {
        "name": "example-client",
        "version": "1.0.0"
      },
      "io.modelcontextprotocol/clientCapabilities": { "elicitation": {} }
    }
  }
}
```